**Do custom categories switch off the default scan?**

They do not: every default category remains part of the audit when a team supplies its own categories. The reason lies in how the prompt is assembled, since the added text is placed after the default category called "Data Exposure" in the security audit prompt. The result is an extension of the default scan, not a substitute for it. This is how custom security scan instructions work in the Claude Code Security Reviewer Action (anthropics/claude-code-security-review).